**Q: One of our people is in two groups with different custom roles in Claude Enterprise. I figured the stricter role wins. Does it?**

It works the other way. Model access is additive, so the member can use every model that any of their custom roles grants, provided the model is enabled at the organization level. Effort limits, which cap computation per response, take the highest cap: for each model, the member gets the highest maximum effort level allowed by any of their roles. The organization's cap for that model still applies and is never exceeded. A restrictive role therefore doesn't take away a model that the member's other role grants.